From 7 to 18 models can be paired with a summary followed by word-for-word recent turns, depending on where Claude is called. The low end is Microsoft Foundry (hosted on Azure). Amazon Bedrock comes next with 11, Claude Platform on AWS has 14, and Amazon Bedrock (bedrock-runtime) has 16. Google Cloud (Google managed) and Microsoft Foundry (hosted on Anthropic) reach 17 each, one short of the Claude API at the top. These figures describe keep-tail compaction on the Messages API, which is in beta on all of those platforms.